Folders that Claude pulls in dynamically when carrying out specialized tasks became part of the Claude Platform on October 16, 2025. Their contents were instructions, scripts, and resources, and they worked only with the code execution tool turned on. Anthropic released this capability in beta, identified as `skills-2025-10-02`, and named it Agent Skills.